A typed client that a telecom developer generated for Claude's organization data throws a "missing field" error, but only when listing sessions. The shared response model marks `has_more` as required.

The local and remote session endpoints of the Compliance API do not return that field. They paginate with page tokens: pass the response's `next_page` as `page`, and finish when `next_page` is `null`. Other paginated Compliance API endpoints do include `has_more`, so sessions and session messages deserve their own response model with a different stop condition.

Ordering differs within this family too. Sessions are listed newest first, whereas session messages are oldest first by default. For local sessions, complete each pass through the pages within 24 hours: message tokens expire 24 hours after the first page, and older list tokens can skip sessions.